brevo-campaign-drafts, one of the skills in the Claude marketplace plugin Brevo Skills – Automations.app, drafts a Brevo email campaign or newsletter. The listing names five things that come with the draft: audience criteria, a subject, preview text, merge fallbacks and a pre-send review.